One request, one response, done: that is the whole design of a sync script at a recipe-sharing app, and its author now wonders what happens when the security sign-offs don't fit in a single response.

The Compliance API Activity Feed on Claude Platform returns pages. For Security posture activities, a scheduled run starts without a cursor, stores each unseen activity, and stops when `has_more` is false. Otherwise it passes `last_id` as `after_id`, which with `order=asc` returns the next page of newer activities:

```text
query = activity_types[]=org_security_control_attestation_updated
      & created_at.gte={now - 4 hours}
      & order=asc
      & limit=5000
cursor = null
loop:
  if cursor is null:
    page = GET /v1/compliance/activities?{query}
  else:
    page = GET /v1/compliance/activities?{query}&after_id={cursor}
  for activity in page.data:
    if activity.id is not in stored_ids:
      store(activity)
      add activity.id to stored_ids
  if not page.has_more: break
  cursor = page.last_id
```

The cursor resets to null on every run, so each run re-reads its full window.